# How to check your TXT record before `mcp-publisher login dns`

DNS authentication for the official MCP Registry (in preview) depends on an MCPv1 TXT record, which holds a proof record of the form `v=MCPv1; k=...; p=...`. These steps confirm the record before you log in with the `mcp-publisher` CLI.

1. Query the exact domain that you will pass to `--domain`:

   ```bash
   dig TXT example.com +short
   # Expect a record like:
   # "v=MCPv1; k=ed25519; p=CmELkdW27Q+pySZRD1ezkXAG/SbeDhGWAjtuKKMKixg="
   ```

2. If no MCPv1 record comes back, review the record's name and value at your DNS provider. After a correction, allow time for DNS propagation and cached responses.

3. Rule out a misplaced record by querying a selector, which is a prefixed name under your domain:

   ```bash
   dig TXT _mcp-auth.example.com +short
   ```

   A proof record that appears here but not at `example.com` was published under the wrong name. It belongs at the domain itself. The Registry knows two wrong selectors, `_mcp-auth.<domain>` and `_mcp-registry.<domain>`. When it finds a well-formed MCPv1 record at one of them and none at the requested domain, it returns a specific error that identifies the misplaced record.

4. If several MCPv1 records appear, confirm that at least one holds the public key belonging to the private key your login command uses. The Registry tries every valid published MCP key, so a different key in another TXT record cannot take precedence over the correct one.

5. Delete retired MCP authentication records once they are no longer needed. Keep the keys that are still in use, and keep TXT records that belong to other services.